**Why did I get a denied tool call with no `evaluation` object at all? My parser crashed on the missing key.**

Check whether the tool named in the event is enabled in that session. In Claude Managed Agents, when the agent names a tool that isn't enabled, the server denies the call without evaluating any permission policy. The tool-use event then has `evaluated_permission: "deny"` and no `evaluation` object, the field that normally names the policy behind an outcome. This differs from a denial under the `auto` policy, which comes with `evaluation.type` set to `auto` and a `reason_code` such as `high_risk`. Make the parser treat `evaluation` as optional. It is also absent on events recorded before the field existed.